Helena maintains a documentation site and wants her Python service to let Claude fix typos in Markdown files. She has heard that the file tool is built in, so she sent requests without declaring anything and wonders how Claude is supposed to know the tool is available.

Claude's text editor tool in the Claude API still has to be declared. Each request includes a small schema stub with two fields, `type` and `name`. For a model whose name does not start with `claude-3`, the stub is:

```python
{
    "type": "text_editor_20250728",
    "name": "str_replace_based_edit_tool",
}
```

Claude sees these two fields and automatically expands them into the full text editor specification behind the scenes, so Helena never writes out the operations and their inputs. The stub differs by model, and the functions that actually edit her Markdown files remain hers to write.